# Glossary: skill terms in Claude Managed Agents

These entries describe the beta skills feature of Claude Managed Agents, which uses the beta header `managed-agents-2026-04-01`.

**Skill.** A reusable resource, stored as files, that carries workflows, context and best practices for one domain. With skills, a general-purpose agent becomes a specialist. Whatever its origin, a skill is used automatically by the agent when it is relevant to the task.

**Pre-built Anthropic skill.** A skill for a common document task: `pptx` for PowerPoint, `xlsx` for Excel, `docx` for Word, or `pdf` for PDF files. All workspaces have these already, and you neither create nor upload them.

**Custom skill.** A directory that you write yourself. It holds a `SKILL.md` file along with any supporting files, and it reaches your workspace as either a zip archive or a set of individual files.

**`skill_*` ID.** The identifier returned when a custom skill is created. You cite it later to attach that skill to an agent.

**Attaching.** Listing a skill in the agent's `skills` array (`Skills` in C# and Go), which is done when the agent is created. On Amazon Bedrock, agents get skills from folders instead, without the Skills API.

**`version`.** An optional field (`Version` in C# and Go) on an entry in the `skills` array. Give it a specific version to pin the skill, or give it `latest`. An entry that leaves it out gets `latest`. Anthropic skills and custom skills both accept it.

**Session skill limit.** A session supports up to 500 skills. The count covers every agent in the session and is deduplicated, so `pdf` attached to three agents counts as one skill.